**Is a result event guaranteed for every tool call a subagent makes in Claude Managed Agents? My cleanup logic depends on it.**

It isn't. When the server closes a subagent's call, the session stream can show only the status of that subagent's thread. Anthropic's TypeScript reference custom tool loop handles this by discarding all calls whose `session_thread_id` matches the thread:

```typescript
function dropThread(threadId: string) {
  for (const call of calls.values()) {
    if (call.session_thread_id === threadId) calls.delete(call.id);
  }
}
```

Two events trigger `dropThread(event.session_thread_id)`. One is `session.thread_status_terminated`. The other is `session.thread_status_idle`, but only when `stop_reason.type` is something other than `requires_action`; with `requires_action`, the thread's calls stay in the `calls` map.